The Study Rationale is Section 2.1 of the protocols drafted by the clinical-trial-protocol skill in Anthropic's healthcare plugin (repository anthropics/healthcare). Claude is instructed to write it as 2-4 paragraphs, with a target of 50 lines. The paragraphs address four topics in a fixed order: the clinical problem first, then the evidence gap, then why the study is being done now, and finally the impact the study will have.